Rashid, a policy researcher, asks Claude Code to pull a page from a municipal records site that he knows is sluggish. The fetch ends with `No data for <n>s. The site or this network isn't answering.`, where `<n>` is a number of seconds. His workaround has been to load the page in a browser, wait, and paste the text into the session.

When the site is slow, Claude Code offers a setting for this: the `CLAUDE_CODE_WEBFETCH_SILENCE_MS` environment variable. Rashid sets it to a longer time, expressed in milliseconds. An example value of two minutes looks like this:

```
export CLAUDE_CODE_WEBFETCH_SILENCE_MS=120000
```

The unit deserves care, since the message counts seconds and the variable counts milliseconds. This remedy is meant for slow sites; the message also names the network as a possible cause.